**Reaching a firewalled database without hosting the sandbox**

A library's catalog assistant needs to query a lending database that sits behind the firewall, fronted by a private MCP server. The developer assumes he must run the agent's whole sandbox on library hardware just to get at it.

He doesn't have to. In Claude Managed Agents (beta), a session running in Anthropic's cloud sandboxes can reach private MCP servers through an MCP tunnel, which controls how Anthropic reaches MCP servers in your network. A server in front of a database or an internal API behind your firewall is a typical example.

If the library later adopts self-hosted sandboxes, so that tool execution happens on its own machines, it keeps its options. A self-hosted session can use tunneled MCP servers or public ones.